**Which exit code goes with JSON output from a Claude Code hook?**

*My hook prints JSON to control a tool call. What do I exit with?*

Exit 0. That code means success, and it is the one intended for hooks that print JSON for structured control. Claude Code applies whatever JSON output fields the hook printed, and the triggering action goes ahead unless those fields block or deny it. So a hook that exits 0 can still stop a tool call: the decision travels in the JSON fields rather than in the exit code. Hooks that start a background process are an exception to this rule, so check their behavior separately if your script launches one.